`ChatbotClient` and `TeamChatClient` are the two classes used in the multi-client example of the Zoom plugin's rivet-sdk skill, found in Anthropic's knowledge-work-plugins repository. Each is imported from a separate Zoom Rivet module: `ChatbotClient` comes from `@zoom/rivet/chatbot` and `TeamChatClient` comes from `@zoom/rivet/teamchat`. The example opens with these two lines:

```javascript
import { ChatbotClient } from "@zoom/rivet/chatbot";
import { TeamChatClient } from "@zoom/rivet/teamchat";
```